A developer building a podcast transcript summarizer has pasted the same secret into three places: his laptop shell, his CI pipeline and a desktop prompt-testing tool. He wonders whether one shared secret is the intended setup.

For the Claude API, the credential is chosen by where the code runs, so the three places get different answers:

- **His laptop:** on your own machine, sign in with the CLI, Anthropic's `ant` command-line tool.
- **The CI pipeline:** in CI, or on a server with an identity provider, use Workload Identity Federation.
- **The prompt-testing tool:** if it accepts only a key, use a Developer API key.

A Developer API key is the choice for cases where neither CLI sign-in nor Workload Identity Federation works. In his setup, only the tool that needs a key calls for one.